**Q: New here. If I ask Claude on Amazon Bedrock to count to ten and tell it to stop at "5", I should get 1 through 5, right?**

Not quite: the 5 is left out. A stop sequence is a string that ends Claude's response as soon as Claude generates it, and the string itself is not included in the reply. The Claude with Amazon Bedrock course on Claude Academy demonstrates this in Python:

```python
messages = []
add_user_message(messages, "Count from 1 to 10")

chat(messages, stop_sequences=["5"])
```

The call returns "1, 2, 3, 4," and stops before including the "5". Both `add_user_message` and `chat` are the course's helper functions, and `chat` passes the list to `client.converse` as `stopSequences` inside `inferenceConfig`.